Relative scoring governs every figure in Claude's Global-MMLU multilingual table. A language's number is a percentage of the English score achieved by the same model, so English is fixed at 100% in each column. The table therefore supports comparing languages within one model and should not be used to rank models. Differences of less than about 1 percentage point fall within measurement noise, such as Claude Opus 5.6 at 99.3% in Italian and 99.1% in German.